Anthropic's guide "Building an AI-native revenue organization," published September 15, 2026, includes a maturity model for sales organizations adopting Claude. The model shows two things: where an organization stands today, and what it takes to reach the next level. It is one of several parts of the guide, which covers rolling out Claude across sales and is written for revenue leaders.